Confirm which AWS account your terminal is using before you create a customer-owned storage bucket for Enterprise Frontier Safeguards (beta) in Amazon S3. The check is the same whether you chose the CloudFormation or the Terraform setup file, and either file first goes in a folder with nothing else in it, because any other `.tf` file there would be loaded by Terraform too. Continue only if the account shown is the one for your bucket. The command that shows it:

```bash
aws sts get-caller-identity
```